The JWKS is the set of keys that Anthropic uses to validate signatures on Kubernetes service account tokens in Claude Workload Identity Federation (WIF). Anthropic can get it in either of two ways. In the first, the issuer's JWKS endpoint is open to the public internet over HTTPS on port 443. In the second, you fetch the JWKS from within the cluster and register it on the federation issuer in `inline` mode. One of the two is a prerequisite for Kubernetes WIF.